A nonprofit employee who wants to learn how Claude can help with researching grants, reaching out to donors, writing impact reports or running volunteer programs can find that training in one place. An admin who has to set up Claude for the organization is served by the same material. Claude Academy groups these courses, guides and workflows in its collection named "Claude for nonprofits".